A backend that makes server-side calls to the Zoom REST API in the Server-to-Server (S2S) OAuth pattern does so with an S2S access token, so it has to obtain that token first. The partner-built Zoom plugin for Claude, published in Anthropic's knowledge-work-plugins GitHub repository, covers this in its guide to S2S OAuth with webhooks. There the purpose of the zoom-oauth skill is given as correctly minting S2S access tokens, and the identifier named for that minting is `account_credentials`.